**A reminder sent after a command has no effect**

An agent harness built on the Claude API returns the output of a command to Claude Opus 5.6 and follows it with a system message carrying a reminder. The model continues as though the reminder weren't there. Position matters in this case, since system messages coming after tool results can be ignored by this model. The harness should start the system message with an introductory line.